Server-managed settings are Claude Code settings delivered from the claude.ai admin console. On an Enterprise plan, they let an administrator give each group its own configuration, which is one way to assign different plugin marketplaces to different users. A group's configuration doesn't merge with the organization-wide one. It therefore has to contain every setting and every marketplace that the group needs.